The newest build of a marina operator's slip-booking plugin shows an error where its security result should be, and the developer wonders whether trying to make it live is pointless. In the Plugins API for Claude Enterprise, with content scanning turned on, the answer depends on the `reason` inside the version's `content_scan`. When `status` is `errored` and `reason` is `scan_unavailable`, a request to make that version the served version (`POST /v1/organizations/plugins/{plugin_id}`, `write:plugins` scope) checks the scan again, and the fresh result determines the response. A `503` means the result is still unavailable. A `400 scan_failed` means the scan could not run. Any other `errored` reason returns `400 scan_failed` as well.

One thing stays unknown in the `scan_unavailable` state: the response does not show whether the scan is withholding the plugin from members, so his script should report that as undetermined.